An editor at a trade magazine, Bertrand, wants an agent to select a whole paragraph in the web-based draft before replacing it. His colleague wiring up the agent asks which kinds of mouse click are available.

The Claude Messages API browser toolset has five click actions, and each acts either at a viewport coordinate or on an element by reference. They are `left_click`, `right_click`, `middle_click`, `double_click` and `triple_click`. The last two use the left button: `double_click` is a double left-click, and `triple_click` is a triple left-click.

For Bertrand's job, `triple_click` is the relevant one, since it typically selects a line or paragraph. That result is typical and not guaranteed. The click can be aimed at a pixel position in the viewport or at a reference returned by an earlier `read_page` or `find` result in the same tab.